`strict: true` turns on strict tool use for a tool definition. On Claude Opus 5.6, add it only to custom tools whose `input_schema` fits the JSON Schema limitations. One of those limitations is that every object must set `additionalProperties: false`. Code that uses strict tools should also handle output that fails the schema and remove nonstandard schema keywords.